People with Individual accounts who wanted Cowork in a browser or on a phone were the audience for a claude.com changelog entry dated July 7, 2026. In that entry, marked Beta, Anthropic announced that the feature had moved beyond the desktop to two more surfaces, web and mobile. The feature in question was Claude Cowork, part of the Claude product.